# Decision guide: four Messages API betas for multi-turn agents

Each of these Claude API features, introduced on September 1, 2026, needs its own beta header. Choose by the need.

**You want more or less effort from a certain point onward.** Use per-message effort, with the header `mid-conversation-output-config-2026-07-01`. Place a `role: "system"` message containing `output_config.effort` inside `messages`. Later turns use the new effort, and the prompt cache is preserved. It is in beta for Claude Fable 5.1, Claude Mythos 5.1, and Claude Opus 5 on the Claude API, and on Google Cloud with the same header.

**You want an instruction to apply to one turn.** Use a turn-scoped system message, with the header `mid-conversation-system-clear-at-2026-08-21`. Setting `clear_at: "next_user_message"` on a mid-conversation `role: "system"` message makes it render only for the current turn. It then remains in the history and costs no tokens. Repeated reminders don't accumulate, and both the prompt cache and later thinking blocks stay valid.

**You want to show progress without showing reasoning.** Set `thinking.display` to `"updates"`, with the header `thinking-display-updates-2026-08-18`. Reasoning arrives with an empty `thinking` field, as it does under `"omitted"`. The short progress updates that Claude Fable 5.1, Claude Mythos 5.1, and Claude Fable 5 write between tool calls arrive as text, with at most one `thinking` block before a tool call.

**You want to see or control what happens to replayed thinking blocks.** Send `thinking-binding-controls-2026-08-01`. The response's `input_transformations` field lists blocks that were dropped. On Claude Fable 5.1, the API checks that nothing before a thinking block has changed, and `prefix_mismatch_behavior` sets whether failing blocks are rejected or dropped.